An internal admin dashboard, written in Rust, has a dropdown that should offer every Claude model available through the Claude API. The developer calls the method that lists models once and starts wondering how to loop for whatever comes after the first batch.

List methods in the Anthropic Rust SDK, which is in beta, return a single page per call. A hand-written paging loop is unnecessary, because `auto_pager()` yields every item and the SDK requests further pages when it needs them. Chain it onto the list call, then pull items with `try_next()` until none remain:

```rust
let mut models = client.models().list(ModelListParams::new()).auto_pager();
while let Some(model) = models.try_next().await? {
    println!("{}", model.id);
}
```

For the dropdown, the developer replaces the `println!` with code that collects each `model.id` into the list of options.